The Video SDK Flutter 5-Minute Preflight Runbook is a checklist file in the partner-built Zoom plugin for Claude, kept in the GitHub repository anthropics/knowledge-work-plugins at `partner-built/zoom-plugin/skills/video-sdk/flutter/RUNBOOK.md`. It is meant to be worked through before deep debugging of a Zoom Video SDK integration for Flutter. The runbook describes itself as an operational convention that is recommended, not as a required skill file. The entrypoint of the skill is `SKILL.md`.